A solutions architect at a game studio is planning next quarter's infrastructure. The studio's services are spread over several AWS locations, and he wants to know how widely he can expect to reach Claude through AWS and what geographic choices exist for running the model's requests.

Anthropic addressed both points when it announced general availability of the Claude Platform on AWS on May 11, 2026. It said that the offering would be available in most AWS commercial regions. It also said that the offering would support two inference geographies, global and U.S. The statement was worded in the future tense and said "most" regions, not all of them, so the architect should not assume from it that every region his studio uses is covered.